**Comparing custom roles on a single connector**

Two custom roles in a Claude Enterprise organization may permit different things on the same connector. To view the permissions role by role, take the connector's `id` and call `GET /v1/organizations/connectors/{connector_id}/rbac_roles`. The call covers one connector at a time. It's part of the beta Connectors API, so include `anthropic-beta: ce-connectors-2026-09-16` or expect a 404 Not Found. A Compliance Access Key scoped with `read:compliance_org_data` is enough, provided the Compliance API is on and HIPAA readiness isn't enabled for the organization.